The **Cowork** option in Claude's message box starts a session in which Claude works through the steps to reach an outcome that the user describes. It appears next to **Chat** on accounts with the legacy setup. If selecting **Cowork** produces a request to upgrade, the user's current plan does not include Cowork. That differs from the option being hidden altogether, which has causes such as incognito being on or the organization having turned Cowork off.